**`cmek` for keys, `storage` for buckets**

`cmek` and `storage` are the two entries in `programs.efs.features` that concern resources held by the platform or by its customer. On Claude Platform, under Enterprise Frontier Safeguards (EFS), `cmek` lets the customer's traffic use an encryption key held by either party, and `storage` does the same for a bucket. Each one reports its own `status`, `active` or `inactive`, on the customer's user profile:

```json
"cmek": { "status": "active" },
"storage": { "status": "active" }
```